Wendell deploys a `managed-settings.json` file for Claude Code and also relies on the sandbox limits in Claude Desktop on third-party (3P). In Code, the app's embedded Claude Code interface, his file makes Claude Code ignore the desktop policy by default. He wants both.

He sets one key in the Claude Code managed settings:

```json
{
  "parentSettingsBehavior": "merge"
}
```

Claude Desktop's policy values are now layered under his Claude Code policy. This requires Claude Code v2.1.133 or later, which Claude Desktop on 3P includes.

Server-managed settings, a Claude apps gateway, and a `policyHelper` work differently; a `policyHelper`'s output is never merged with Claude Desktop's values. If `managedMcpServers` lists a server or `allowedPluginMcpServers` is set, `"merge"` stops Code sessions from loading MCP servers that users add. Under `"merge"`, `sandbox.filesystem.allowManagedReadPathsOnly` and `allowManagedPermissionRulesOnly` weaken `blockReadsOutsideWorkingDirectories`, so Wendell leaves both out.